`decision` is a required field on the selection record, the entry that the `supplier-quote-request` skill in Anthropic's claude-for-manufacturing plugin writes when a buyer decides a sourcing event. The supplier-bid contract types it as an enum with four values: `award`, `split_award`, `no_award` and `rebid`. The contract's worked example, in which the buyer picks one bid, sets it like this:

```yaml
decision: award
```